A consent dialog for one-click installation of a local Model Context Protocol (MCP) server can fail in three acknowledged ways. The person may accept a malicious command even after being warned, an advanced attacker may disguise a command so that it looks legitimate, or the MCP client may build the controls incorrectly. These are called user override, sophisticated obfuscation, and implementation gaps, and they are the residual risks listed in SEP-1024, created 2025-07-22. Being Final, that proposal omits any protocol changes made after it was finalized.